**I hit Approve in my browser. Now what? It's my first time using Claude in Word at my agency, and I thought a chat box would pop right up.**

Switch back to Word and look at the Claude pane. After you approve sign-in in the browser, the pane of Claude for Microsoft 365 (in early access in Claude for Government) shows **You're signed in**. Select **Continue** to open Claude. Because this is your first sign-in, there is an extra stage: the pane shows a short welcome and a notice to acknowledge before the chat box appears. The flow is the same in Excel and PowerPoint, the other two applications where the add-in is installed.